**Q: Presumably Qonto put raw model performance first when choosing an AI provider for its agents and dealt with compliance afterwards?**

The order was the reverse. Sophie Cornay, Business Unit Manager of Qonto's AI Lab, said that "Since we are a financial institution, we need to work with providers that are compliant," and added: "Security is the foundational layer, and then it's about performance." Qonto's agents operate inside customers' bank accounts and touch real money and real financial data. Anthropic's case study on Qonto reports that the company accessed Claude through Amazon Bedrock, with GDPR and EU AI Act compliance handled at the provider level.